**When a background session can't relaunch a workflow run**

Some dynamic workflow runs in Claude Code, where a script directs many subagents, cannot be relaunched once the session is in the background. This happens when the run was started from a script file's path that sits outside `~/.claude/projects/`; a script kept in your working directory is one example. The way forward after a failed background relaunch is a completely new run, which you request from Claude. The error that calls for this step reads `nothing to resume`.